**Scoping memo: a shelf-photo agent for a retailer that builds on AWS**

*Request.* The retailer wants an agent built with Claude Managed Agents to look at store shelf photos, plus a simpler Messages API job that labels product shots. Photos are uploaded once through the Files API and referenced by `file_id`, the identifier that the upload returns.

*Platforms for the agent.* Claude vision inside Managed Agents is listed on four platforms: the Claude API, Claude Platform on AWS, Claude Models on Google Cloud (Anthropic managed) and Amazon Bedrock. Two of them are AWS options. Amazon Bedrock (bedrock-runtime) has no such listing and drops out for the agent.

*Option A: Claude Platform on AWS.* Vision availability matches the Claude API in both the Messages API and Managed Agents, with no platform-specific restriction listed.

*Option B: Amazon Bedrock.* The agent can see images here, but Bedrock is the single Managed Agents platform of the four that requires base64 sources, where the encoded photo is embedded in the request. The `file_id` design would have to go, and URLs are no substitute, since both Bedrock variants and Claude Models on Google Cloud (Google managed) accept neither source type. The labeling job would face three Messages API restrictions:

- base64 sources only;
- at most 5 MB per image;
- a lower total request size.

The 5 MB cap counts the base64-encoded photo, so any pre-send check must run after encoding. Amazon Bedrock (bedrock-runtime) would impose the same three restrictions on the labeling job.

*Recommendation.* Option A meets both workloads without the base64-only rule. Option B is workable if the retailer accepts rebuilding image delivery around base64.